**Q: My listener class for the Zoom Windows Meeting SDK only needs one or two callbacks. I can just override those and skip the rest, right?**

No. According to the Virtual Method Implementation Guide in the partner-built Zoom plugin (in Anthropic's `knowledge-work-plugins` repository), the Zoom SDK requires you to implement all pure virtual methods from its C++ interface classes, even platform-specific ones. A pure virtual method is one declared with `= 0` in the header. If a single one is missing, you get abstract class errors at compile time. For callbacks that you don't need, the guide says an empty stub is fine:

```cpp
void MeetingServiceEventListener::onAICompanionActiveChangeNotice(bool bActive) {
    // We don't care about AI Companion status
    // Empty implementation is fine
}
```